**Worked example: sorting a site owner's requests with Wordpress MCP**

Suppose a person runs a WordPress site with a WooCommerce store and uses Wordpress MCP, the Claude marketplace plugin that manages WordPress sites through the WordPress MCP Adapter. The plugin's listing says that it covers content, admin, WooCommerce and more. The owner makes five requests, and each can be matched to a component by the wording in the listing.

1. *"Review site health for me."* This belongs to wp-admin, the component for site administration through the MCP Adapter. Its listed uses also include checking site status, checking plugins, updating settings and managing users.

2. *"How do inventory and sales look?"* Both topics appear under wp-woocommerce, which handles WooCommerce store management through the WordPress MCP Adapter. Orders, products and customers are on the same list, along with the general words "WooCommerce", "store" and "ecommerce".

3. *"Draft a blog post about the new range."* Drafting a blog post is a listed use of wp-content, the component that manages WordPress content through the MCP Adapter. Creating a post, editing a page, managing media and "update my WordPress site" are listed there too.

4. *"Publish that content, then show me the coupons."* The request spans two components, since publishing content is listed for wp-content and coupons for wp-woocommerce.

5. *"Manage comments on the post."* Although the comments sit on a blog post, the listing places "manage comments" under wp-admin.